**Don't mark a customer as disconnected on one word**

Code that scans Claude API error text for "revoked" and flags the customer as gone will misjudge some cases in the linked billing beta. An old access token is revoked whenever a refresh issues its replacement, and the customer's connection to your user profile can remain in place. Expiry, replacement by a refresh and revocation all stop a token from working. Each leads to the same response, a 401 `authentication_error`.